# Questions and answers: model pins for Claude Code on Agent Platform

These answers cover Claude Code on Google Cloud's Agent Platform, formerly Vertex AI. A pin is an `ANTHROPIC_DEFAULT_*_MODEL` environment variable set to a specific model ID.

**We pinned only Sonnet. Does the default model become Opus?**

It stays on your Sonnet model. When `ANTHROPIC_DEFAULT_SONNET_MODEL` steers the default and `ANTHROPIC_DEFAULT_OPUS_MODEL` is absent, Claude Code keeps the steered Sonnet model as the default. This does not hold when the `enforceAvailableModels` setting, which restricts startup checks to the `availableModels` allowlist, is on.

**How do I use Haiku 5.5?**

Run `claude --model claude-haiku-5-5` from your shell. The command requires Claude Code v2.1.293 or later.

**Our project can use a newer model, so why is there no prompt to update the pin?**

Claude Code normally offers at startup to update an older pin, but it leaves some pins alone. A pin in the `env` block of managed settings is not prompted. On v2.1.354 or later, the same is true of pins in the `env` block of project settings, of local settings, or of settings supplied through `--settings`.

**Can a region override suppress the prompt?**

On v2.1.354 or later it can. `VERTEX_REGION_CLAUDE_*` variables override the region for a model version, as in `VERTEX_REGION_CLAUDE_4_6_SONNET=europe-west1`. If the pinned model's variable names a region that is not `global`, not your default region and not the newer version's region, Claude Code doesn't prompt you to update that pin.